**An error traced to the speed parameter**

Suppose some calls begin failing after a change from Claude Opus 5.5 to Claude Opus 5.6, and all of them ask for fast mode. Claude Opus 5.6 returns an error if fast mode isn't available for the request. Confirming availability before the migration and revising the affected calls heads this off. To locate them, search the code for `speed: "fast"`, the setting that requests fast mode.